**How `rename_session()` writes a title**

`rename_session()` in the Claude Agent SDK for Python (v0.1.51+) never rewrites a session's transcript file. It appends a title entry instead, which keeps the operation cheap and idempotent. Calling it twice for one session causes no conflict: the newer title is the one that wins.

```python
from claude_agent_sdk import rename_session

project_dir = "/path/to/project"
rename_session(session_id, "Draft name", directory=project_dir)
rename_session(session_id, "Final name", directory=project_dir)  # this title wins
```